A museum's audio-guide team keeps a spreadsheet of identifiers. Each time they create a Claude Managed Agents resource, someone pastes its ID into whichever definition depends on it, taking care to create things in the right order.

`ant apply`, in Anthropic's `ant` CLI (2.18.0 or later), replaces the spreadsheet. Files reference one another by path, relative to the file that names the path, rather than by ID. The agent file `agents/guide-writer.md` names its skill directory in the frontmatter:

```yaml
skills: [../skills/exhibit-style]
```

The deployment file `deployments/nightly.md` names its agent and environment:

```yaml
agent: ../agents/guide-writer.md
environment_id: ../environments/cloud.yaml
```

Running `ant apply deployments/nightly.md` also applies whatever that file references, in dependency order, and fills in the IDs. One exception applies: `vault_ids` on a deployment takes `vlt_...` IDs, not paths.